**Why a restricted subagent may still have Write and Edit (Claude Agent SDK)**

A subagent (an agent instance that the main agent delegates a subtask to) can hold Read, Write, and Edit even though its definition never names them. In the Claude Agent SDK, this happens when `memory` is enabled for that subagent, because those three tools are then added to the ones listed. Consider this TypeScript field:

```typescript
tools: ["Grep", "Glob"]
```

Ordinarily the subagent gets Grep and Glob. Once `memory` is on, the set becomes Grep, Glob, Read, Write, and Edit. Anyone checking what a subagent can do should therefore look at both `tools` and `memory`.